**Measuring retrieval and answers independently**

A retrieval augmented generation (RAG) system can be scored on two separate questions: whether it fetched the right document chunks, and whether its final answer was correct. The Claude Cookbook's RAG guide of July 2, 2024 measures its baseline both ways, in two consecutive Python calls over the question set `eval_data` and the vector database `db`. Chunk quality is scored first, yielding seven values; answer correctness follows, yielding two. Those calls go to `evaluate_retrieval` and then `evaluate_end_to_end`.

```python
avg_precision, avg_recall, avg_mrr, f1, precisions, recalls, mrrs = evaluate_retrieval(
    retrieve_base, eval_data, db
)
e2e_accuracy, e2e_results = evaluate_end_to_end(answer_query_base, db, eval_data)
```